**Three retry policies compared for a Claude API eval harness**

During an eval run, some requests meet transient errors such as 429 and 529. The harness, the code around the model call, can respond in three ways.

| Policy | What happens | Verdict |
|---|---|---|
| No retry | The errors appear as spurious failures. A variant, or a time of day, can look worse than it really is. | Distorts comparisons |
| Retry with zero delay | Cost multiplies invisibly, and a single 429 can grow into a torn-down batch. | Worse than no retry |
| Backoff with jitter and capped attempts | The harness waits a randomized interval before trying again and stops at a set number of attempts. | The policy to use |

**Record what the policy did.** Backoff fixes the behavior, but the data must also show that retries took place. Store the attempt count on every result row. Latency figures can then leave retries out, and anyone reading the results can compare attempts run with attempts scored instead of discovering the gap on the bill.

**Treat case-level re-runs as a separate decision.** Repeating one request after a 429 differs from running an entire failed case again. A runner that does the latter ends up with more than one grade for the case and has to decide which one is kept. The default is the strict rule, under which passed-only-on-retry is a fail. Consider a case that fails on its first run and passes on its second: it is recorded as a fail, and the usage of both runs is counted, since every attempt's usage belongs in the total.